The board of a home energy monitoring company meets next month, and the VP of engineering has only anecdotes to support rolling Claude Code out beyond the pilot group. Directors also want to know how it stacks up against the Copilot and Cursor seats already in use.

The Claude Code Analytics API supplies hard numbers for this. It is an Admin API endpoint, `/v1/organizations/usage_report/claude_code`, that returns daily aggregated metrics for Claude Code usage on the Claude API authenticated against the company's Claude Console organization.

An executive dashboard on development velocity can chart `commits_by_claude_code`, `pull_requests_by_claude_code`, and `lines_of_code.added`. An ROI case for justifying and expanding adoption can set that output against `estimated_cost.amount`, given per model in cents USD. Exported metrics can be compared with figures the company gathers for Copilot and Cursor. Pilot members who signed in with a Claude subscription plan will be missing from the data.